The MCP connector (beta), which lets Claude call tools on a remote MCP server from the Messages API, needs extra care in multi-turn conversations. On Claude Opus 5.6, Claude Sonnet 5.6, Claude Fable 5.2 and Claude Mythos 5.2, a change to the server's tools counts as an edit to the conversation history. The next request can then return a 400, so multi-turn code should pin the tool list.